Whether fresh objects in your bucket tell you anything depends on who else writes there. If a single Claude Platform workspace on Enterprise Frontier Safeguards (beta) uses the bucket, their appearance means that its bucket selection has taken effect. If another workspace was already sending data, they don't show it. The objects in question are those under `slab/` or `safeguards-data/slab/` in the bucket picked under **Sealed Safety Data storage**.